**I left Auto mode and now Cowork asks about a link I typed myself. Bug?**

*Claude read that exact URL ten minutes ago with no prompt.*

That is expected. In a Cowork task on your computer, if you leave **Auto** mode or **Skip all approvals** mode during the task, Claude can ask again about links that it could fetch before, including links you typed.

The two modes treat links differently while they are on. In **Skip all approvals** mode, Claude fetches any link without asking. In **Auto** mode, an automatic check reviews each fetch, and that check can block the fetch or ask you. All of this describes the latest version of Claude Desktop, and earlier versions and tasks that run in the cloud can differ.